**Q: I administer our Claude for M365 deployment, and the add-ins call our cloud provider directly with no gateway in between. One user gets 401 Unauthorized. What should I go through?**

A 401 means the auth token is invalid or expired. On a direct-cloud connection, verify all three of these:

* The user's Microsoft Entra ID account belongs to the assigned group.
* The account is assigned to the enterprise application in Entra ID, if that application requires assignment.
* The OIDC trust or OAuth client is configured correctly. Bedrock direct relies on an IAM OIDC identity provider and role that trust Entra ID tokens, and Vertex AI direct relies on a Google OAuth client.

Finish these checks before the user logs out, since logging out deletes saved Outlook conversations.